Token providers are the alternative to spiffe-helper's token file when an Idira Secure Workload Access (SWA) workload calls the Claude API. You pass the Anthropic SDK a function that fetches the JWT-SVID, the SPIFFE identity token, from the SWA Agent, and the token stays in memory. The approach depends on a third-party SPIFFE library and isn't available in every language. The federation rule must match your workload's SPIFFE ID, which can differ from spiffe-helper's.